**Questions and answers before adopting client-side fallback**

*What does client-side fallback do?*
It is middleware in the Claude SDKs. After a refusal, it sends the request again to fallback models that the developer has named.

*Is it generally available?*
It is a beta feature on every platform that offers it. Those platforms are Microsoft Foundry, Claude Platform on AWS, the Claude API, Amazon Bedrock, Amazon Bedrock's bedrock-runtime, and Claude Models on Google Cloud, whether Google managed or Anthropic managed.

*Which models work with it?*
The supported model IDs are `claude-haiku-5-5`, `claude-sonnet-5-5`, `claude-sonnet-5-6`, `claude-opus-5`, `claude-opus-5-5`, `claude-opus-5-6`, `claude-mythos-5`, `claude-fable-5`, `claude-mythos-5-1`, `claude-fable-5-1`, `claude-mythos-5-2`, and `claude-fable-5-2`.

*Can my application stop handling refusals once the middleware is in place?*
Streaming applications still need to handle them. To continue a stream after a refusal, the middleware requires a credit token. Some refusals lack one, and in that situation the stream ends in the refusal even though the list has models left. You then have two options: retry the same request with streaming turned off, or deal with the refusal yourself.

*Does it cover every Messages call?*
Only calls to the beta Messages method are covered, such as `client.beta.messages.create`. A call made outside the beta namespace is left untouched and gets no retry.